Each request to a developer's analytics tool ends with a SQL query that anyone can read and run. He wonders whether an inexpensive model could write the queries while a strong Claude model looks them over.

His task fits a documented exception to the usual advice against teams of models in an eval-driven Claude cost search. When a task has a visible, checkable artifact, a multi-model design is worth a task-shape preflight, a check made before investing in it. The reason is that verification transfers between models and capability does not. A second model can check the query, but pairing the two does not hand the writer the strong model's ability.

Qualifying for a preflight is not the same as winning. He still measures the pair on his eval against the best single-model combinations of model and effort, and the pair must beat them.